**What's the minimum code change to move a running conversation from Claude Fable 5.1 to Claude Opus 5.5? A teammate says we need a filter for incompatible thinking.**

Change the model ID from `claude-fable-5-1` to `claude-opus-5-5` and send the same complete conversation. Skip the filter, and don't maintain a separate history for each model. Both models have preserved thinking, under which a thinking block that the new model can't use never triggers an error. The Claude API drops it for that one request, and Claude Opus 5.5 replies without that reasoning. Do confirm that the new model accepts your thinking type, and keep the system prompt, tools and earlier messages the same, since mistakes there can cause a 400 error.